A drafted protocol's enrollment target is taken from `adjusted_n_total`, an output of the sample size calculation, and its regulatory pathway is recorded as IDE (Investigational Device Exemption) or IND (Investigational New Drug):

```json
"enrollment_target": "[from sample size calculation: adjusted_n_total]",
"regulatory_pathway": "[IDE or IND]"
```

File tracking is handled by `waypoint_files`, where foundation points to `02_protocol_foundation.md`, intervention to `03_protocol_intervention.md`, and operations to `04_protocol_operations.md`. These fields come from the example metadata template in Step 4 of the clinical trial protocol skill in Anthropic's life-sciences GitHub repository.